The beta `user-profiles-2026-09-04`, and any earlier user profiles beta, changes what the Claude API returns about enforcement on user profiles. When a request's `anthropic-beta` header includes one of them, the response leaves out `enforcement_status` and `enforcement_actions`, the fields that describe restrictions and bans on a profile. In that same request, the `enforcement_status[]` list filter returns a `400`. Remove that beta from your requests to get the fields.